**Getting project metadata in creation order**

To retrieve metadata about projects through Anthropic's Compliance API, oldest first, call the endpoint that orders its output by creation time. Results ascend by the `created_at` timestamp, which places a project created on June 1 ahead of one created on June 15. Optional filters can restrict which projects come back. This operation is named List projects, and its route is `GET /v1/compliance/apps/projects`.